**A teammate's API request failed and it's sitting there waiting to retry. Do I have to wait out the whole delay?**

Not if it's an in-process teammate, meaning it runs in the default in-process mode of Claude Code's experimental agent teams, where teammates appear in the agent panel below the prompt input. A message from the lead session or from another teammate wakes an in-process teammate that is waiting to retry a failed API request. The teammate then retries immediately and skips the rest of the retry delay. So you can ask the lead to send that teammate a message, and the retry happens right away.